A sentence that opens with "We think..." has two fixes in investment banking materials: attribute the view with "Management believes..." or recast the sentence in the passive voice. Either change removes the first person, which is one of the patterns to avoid according to the IB Terminology Reference. That file belongs to the ib-check-deck skill in the pitch-agent plugin of anthropics/financial-services, an Anthropic repository on GitHub.